**First and later GitLab tokens in Claude Tag**

The first GitLab token added from the **Claude's connectors** tab in Claude Tag is on in every workspace and channel as soon as it is saved. A later token behaves the opposite way. It begins switched off everywhere and stays off until an admin picks the places it should apply, using **Assign access** on GitLab's page.